An identifier controlled by an upstream system, as the `eventId` of an MCP event can be, might make the string that a webhook signature covers ambiguous. A value that the sending server generates avoids the risk, because it is always safe in a header and never includes a `.` character. Ready-made webhook senders, Svix among them, already create their own message identifiers this way. These are reasons why the Model Context Protocol Events extension (SEP-3415, created 2026-10-05) uses a separate, server-generated `webhook-id` for each delivered message.